**Bedtime stories without the author's notes**

A bedtime story app shows its output on a tablet, and the developer wants children to see only the tale, never Claude's planning about plot and characters. She assumes that reasoning must be switched off to stay hidden, so she adds `thinking: {"type": "disabled"}`. The model she uses has thinking always on, and the Claude API rejects the request with a 400 `invalid_request_error`.

The setting was unnecessary. Claude models with thinking always on omit the thinking text by default, so her goal is met without any extra field. She deletes `thinking` from the request, and the model then uses adaptive thinking, the mode selected when the field is absent.

If stories also arrive too slowly or cost too much, that is a separate matter, handled by lowering the effort level in `output_config.effort`.